**Remote policy delivery for Claude Code on Google Cloud: impossible?**

*We run Claude Code through Google Cloud's Agent Platform. My understanding is that centrally pushed settings are only for Teams and Enterprise customers, so we're stuck with files.*

The Claude for Teams or Enterprise requirement applies to delivery through the claude.ai admin console. There is a second route to server-managed settings: run a self-hosted Claude apps gateway, which gives the same remote delivery for gateway sign-ins. It is open to deployments on Google Cloud's Agent Platform, Amazon Bedrock, and Microsoft Foundry. If you'd prefer not to host a gateway, a file-based mechanism (`managed-settings.json`) or an OS-level one (macOS plist or Windows registry) works instead.